**Severity and seriousness compared in the clinical-trial-protocol skill**

The clinical-trial-protocol skill, from Anthropic's life-sciences GitHub repository, has a protocol describe each adverse event (AE) in two ways that are easy to confuse. Both start from the ICH-GCP definition that the skill gives: an AE is any untoward medical occurrence in a participant administered a pharmaceutical product or medical device, whether or not related to treatment. It includes unfavorable signs, symptoms or disease temporally associated with intervention use, and the worsening of a pre-existing condition counts.

*Severity* is a grade under CTCAE v5.0, the Common Terminology Criteria for Adverse Events. ADL stands for activities of daily living.

| Grade | Label | Description |
|---|---|---|
| 1 | Mild | Asymptomatic or mild; no intervention |
| 2 | Moderate | Minimal intervention indicated; limiting instrumental ADL |
| 3 | Severe | Medically significant; hospitalization or disabling; limiting self-care ADL |
| 4 | Life-threatening | Urgent intervention indicated |
| 5 | Death | Death related to the AE |

*Seriousness* follows a regulatory definition, which the skill takes from 21 CFR 312.32 for drugs or 21 CFR 812.3(s) for devices. An event is a serious adverse event (SAE) when it meets any one of six criteria: death; life-threatening; hospitalization, new or prolonged; persistent or significant disability; congenital anomaly or birth defect; or an important medical event requiring intervention. Planned protocol hospitalizations, elective procedures and social admissions are excluded.

The skill stresses that the grade is not the same thing as seriousness. Its example is a Grade 1 reaction that requires hospitalization: the grade is the lowest on the scale, yet the event is an SAE.